image-upscaler is one of the two components included in the Image Upscaler plugin in the Claude marketplace. Its description reads, in part, "Use whenever the person asks for an image to be upscaled, enlarged, enhanced, sharpened or made higher resolution, for print or a large screen." According to the same description, it makes the result as a finished file.